# Chat summary and XLSX file in the lead-finder skill: a comparison

The lead-finder skill in Anthropic's Small Business plugin presents one prospect list in two forms, both defined by its output template: a short summary in chat and a full XLSX spreadsheet.

| | Chat summary | XLSX file |
|---|---|---|
| Coverage | The top 10 prospects | Every company on the list |
| Structure | Company count, profile sentence, "Start with these", "About this list" | 15 columns in a fixed order |
| Scores | No score fields in the template | Fit, Signal and Reachability, each 0 to 10, plus Total |

**What the summary explains.** It begins with the number of companies and a single sentence on what the customer profile turned out to be. Its closing "About this list" block states how many of the owner's customers the list was built from, gives the profile in one line, and says whether sourcing was via Apollo or web research. It also reports how many companies met the bar and how many more were found and cut for weak fit.

**What the spreadsheet records.** Six columns lead because, by the template's account, they are what gets used: Rank, Company, Why now, Contact, Contact route and Contact confidence. Nine evidence columns follow in order: Fit score, Signal score, Reachability score, Total score, Size, Location, Signal source, Warm path and Notes. Claude is told to keep scores numeric rather than text, to sort rows by total score descending, and to freeze the header row.

**Which one stands as the result.** After both are delivered, Claude may add the prospects to the owner's CRM with approval. If the owner declines, the spreadsheet is the deliverable, and the template counts that as a complete outcome rather than a partial one.